Claude Sonnet 5.6, model ID `claude-sonnet-5-6`, is what the Claude API user gets when asking for "sonnet" with no version, for "sonnet 5.6" by name, or for a "balanced" model. Any phrasing that attaches an attribute to Sonnet resolves to it as well, including "newest sonnet", "latest sonnet" and "cheapest sonnet".